**`otlpTracesEnabled`**

`otlpTracesEnabled` turns on trace export, a beta feature, in Claude Desktop on third-party (3P). Unless the key is `true`, the OpenTelemetry export to your collector contains no traces.

```json
{
  "otlpTracesEnabled": true
}
```

Once it is on, chats, tasks, and Code sessions record one trace for each user interaction. The trace contains spans for model requests and tool executions. Every event emitted during a span carries that span's `trace_id` and `span_id`, which ties the event to its trace.